**Q: While reviewing a teammate's PR, I noticed `max_tokens=1024` on a Claude Haiku 5.5 batch job whose answers are one word long. Isn't that a mistake?**

It's deliberate. Claude Haiku 5.5 (`claude-haiku-5-5`) thinks by default, and its thinking tokens count toward `max_tokens`, the request's token cap. That cap has to cover the thinking as well as the visible label. Anthropic's own Python example for the Message Batches API, which asks for a one-word sentiment label, uses the same 1024 and pairs it with low effort:

```python
params = MessageCreateParamsNonStreaming(
    model="claude-haiku-5-5",
    max_tokens=1024,
    output_config={"effort": "low"},
    messages=[{"role": "user", "content": f"Classify as positive/negative/neutral (one word): {text}"}]
)
```

Check that the PR also includes `output_config={"effort": "low"}` if your teammate meant to follow that example.